**Q: Our Claude apps gateway sits on a public IPv4 range that our company owns. Can admins let people `/login` to it from Claude Code? And what are the new network warnings about?**

Administrators can allow it with the `gatewayInternalNetworks` managed setting, added in Claude Code 2.1.268. It lets them permit `/login` to a Claude apps gateway located on their organization's own public IPv4 block.

That release also introduced two gateway warnings. One appears at startup when `access_control.allow_cidrs` is empty. The other is shown a single time, on the first occasion that a request arrives from a public address.